**`api_request` event in Cowork's OpenTelemetry export**

`api_request` is the event that Cowork logs for each API request to Claude. Alongside the standard attributes, such as `session.id`, it carries `event.timestamp` (ISO 8601), `event.sequence` (a counter that orders events sharing a timestamp), `model` (for example `claude-sonnet-5`), `cost_usd` (estimated cost in USD), `duration_ms` (request duration in milliseconds), token counts, and `speed` (`"fast"` or `"normal"`). Cost values are approximations, and official billing data is in the billing dashboard. Cowork monitoring is available on Team and Enterprise plans, and sessions on a user's computer need Claude desktop app version 1.1.4173 or later.